**A spelling mismatch that hides tag values**

Code that reads a project tag value under a different spelling than the stored tag key finds nothing on any row of a Usage and Cost Analytics API report (beta, header `analytics-usage-cost-2026-08-24`). Rows show the stored spelling, so copy it from there. The other thing to rule out is a request that groups by no tag at all. In that case the field itself is empty everywhere (`null`; Python `None`; Ruby and Go `nil`; Java `Optional.empty()`). That field is `tags`, or `Tags` in C# and Go.